The MCP tunnels list in the Claude Console displays only the tunnels of the workspace currently selected, and the MCP server picker for Claude Managed Agents filters the same way. That is because every MCP tunnel on Claude Platform is created in a workspace. The limit is counted differently: the cap of 10 active tunnels covers the organization as a whole, not each workspace separately.